Claude in Chrome is installed from the Chrome Web Store. On Enterprise plans, admins can manage it in Organization Settings and limit it to approved domains. At its general availability on August 26, 2026, it did not yet run on other Chromium browsers or on mobile, and working with files on the computer or with other applications still required the Claude desktop app.